**Sessions that use the proxy while their runner bypasses it**

In one configuration of Claude Code self-hosted runners, session traffic still passes through the self-hosted Agent Proxy while the runner talks to Anthropic on its own, both to register and to make its own calls. The sessions in this setup carry tokens that are not tied to the proxy and also work without it. This arrangement is what results from registering a runner directly with Anthropic.